`usage_report/messages` lets a Console organization make a same-day token comparison for Claude API traffic, by reading hourly buckets for both the before side and the after side. It covers tokens, and no legacy report carries today's dollar amounts. Same-day dollars come from `/analytics/cost` instead, and they can be read once that endpoint's `data_refreshed_at` covers both sides of the comparison.